**What `competitive-analysis` tells Claude to do**

The `competitive-analysis` command, part of the financial-analysis plugin in Anthropic's anthropics/financial-services repository, directs Claude to load a skill of the same name and build a competitive landscape analysis for the specified company or industry. An argument naming a company or industry is used when one is given. Without it, Claude is told to ask the user what to analyze. The command's instructions read:

```
Load the `competitive-analysis` skill and build a competitive landscape analysis for the specified company or industry.

If a company/industry is provided as an argument, use it. Otherwise ask the user what they want to analyze.
```